Charts, playback and recommendations are central to what Claude's marketplace listing for the Melon music plugin promises, and tool names in the plugin match those themes. For recommendations there are `recomm_similar_songs` and `recomm_dj_mallang_songs`, along with `playlist_get_recommended`. The chart tool is named `chart_get`, and the player tool is named `player_play_content`. The tool list of the Melon plugin also contains `newest_get_content`.